List matching for Enterprise Frontier Safeguards (EFS) is a check that a platform runs on its own systems, comparing a customer with Anthropic's eligibility list. There are two ways to run it. The platform can use the matching script that its Anthropic account team supplies along with instructions, or it can apply the rules from those instructions with its own tools. The check sends Anthropic neither the platform's customer list nor the name of any customer.